The model, system prompt and tools in Claude Managed Agents belong to the agent object, where they are set as `model`, `system` and `tools`. Suppose a PHP application wants one session to run with a different system prompt than the one its agent defines. The session can replace the value temporarily, with an effect limited to that single session, by passing its `agent` parameter in the `agent_with_overrides` form.